Agent Approval Check, a GitHub Action in anthropics/claude-code-action, starts each run by looking for AI agent involvement. A run happens when a pull request is opened, pushed to or commented on. The action scans the PR's commits, its author and its reviews for the configured agent identities, which can appear as a committer email, a bot login, or an `APPROVED` review from a bot. If it finds none of these, it posts `success: No agent activity` and stops.